**Q: I've kept books for years and month end is still a slog. What does Claude for Small Business actually do when asked to close a month?**

Anthropic's Claude for Small Business handles this with the `/close-month` workflow, which you can also start with a plain request such as "close September." Claude reconciles your books against the places money moves: sales settlements, card spend, and payroll. Where the figures don't match, it flags the mismatch down to the individual transaction.

Two documents come out of the run. One is a P&L (profit and loss statement) written in plain English. The other is a close packet for your accountant.